**How the subpoena-triage skill ends its work**

The `subpoena-triage` skill belongs to the litigation-legal plugin in Anthropic's claude-for-legal GitHub repository. It triages a subpoena served on the company by classifying it, analyzing scope, burden and privilege, and producing an objections framework, a compliance plan and a deadline calendar. Its final instruction concerns how the output closes.

Claude is told to end with a next-steps decision tree, a short set of options for what to do now. The tree is defined under the `## Outputs` heading of the plugin's CLAUDE.md file, and the skill directs Claude to customize the options to whatever the triage just produced. The division of roles is stated in one line: "The tree is the output; the lawyer picks."

Five branches come by default:

1. Draft the X.
2. Escalate.
3. Get more facts.
4. Watch and wait.
5. Something else.

These defaults are described as "a starting point, not a lock-in," so the options at the end of one triage can differ from those at the end of another.

The drafting branch has to be read alongside one of the skill's stated limits. Subpoena triage does not draft the final objections letter. What it produces is the objections framework, a table that lists each objection with its legal basis, the categories it applies to and its strength. The letter itself is drafted by the user together with outside counsel. The skill file mentions a dedicated objections-draft skill, but only as a future item.